The `{"type": "computer_toolset_20260801"}` entry in a Messages API request's `tools` array enables the computer use toolset on the Claude API. That single entry stands for 17 member tools, the individual desktop actions Claude can call; `screenshot`, `left_click`, `type` and `zoom` are four of them. No beta header is needed. In the Python SDK:

```python
client = anthropic.Anthropic()

response = client.messages.create(
    model="claude-opus-5-6",
    max_tokens=1024,
    tools=[{"type": "computer_toolset_20260801"}],
    messages=[{"role": "user", "content": "Open the settings window."}],
)
```